**Counting tokens on Amazon Bedrock from Ruby**

Counting tokens through Amazon Bedrock in Ruby became supported on 2026-12-16, when the Anthropic Ruby SDK extended token counting to its Bedrock client. IAM user and root user were also added as caller types for Amazon Bedrock on that date. Both changes belong to version 2.22.0 of the SDK.